**I'm planning to let my agent call our REST API directly. I assume that's fine for one service but gets painful later. Is that right?**

Yes. Anthropic's April 22, 2026 article on building agents with MCP describes direct API calls as the place most teams start. The agent either writes code that issues HTTP requests inside a code-execution sandbox or uses a generic function-calling tool. That works for one agent talking to one service, or for a small number of integrations that don't need reuse across agent platforms. The trouble comes at scale. Without a common layer between agents and services, every agent–service pair becomes a bespoke integration with its own auth handling, tool descriptions and edge cases. Anthropic calls this the M×N integration problem.